Prerequisites for Enterprise Frontier Safeguards (EFS, in beta) on Claude Models on Google Cloud (Anthropic managed) number three, and the last is conditional:

- `roles/claude.admin` on the Google Cloud project whose organization will use EFS.
- Access to EFS for your organization. Getting access can change settings that you can't change back.
- Customer-managed keys turned on for your organization, if you want to use your own key.